**Server and sandbox values files when moving to 0.20.0**

Values files configure self-hosted Claude Managed Agents on Kubernetes. There is a server values file, `cma-server-values.yaml`, plus sandbox values files such as `cma-values.yaml`. For the 0.20.0 upgrade, all of them are copied into the top directory of the newly extracted archive. Each copy then gets this line at its top level:

```yaml
release: 0.20.0
```

The sandbox copies need the line just as the server copy does. A copy that lacks it causes `helm upgrade` to fail.